A strategy memo, a set of CRM figures and last quarter's board update can each become a new presentation in a conversation with Claude. The memo might be reworked into 10 slides, one per recommendation plus the decisions needed. Q3 revenue and churn can be drawn from the CRM when it's a connected tool. The older deck can serve as a pattern that Claude refills with numbers from a spreadsheet. All three routes are ways of asking Claude Slides for a deck.